"🤖 Agent ${AGENT_NAME} (Task ${TASK_NUMBER}, PR #${PR_NUMBER}) is idle." is the line a swarm coordinator receives in its tmux session, with the variables filled from the agent's settings file. Delivery depends on `tmux has-session -t "$COORDINATOR_SESSION"` succeeding for the session named in `coordinator_session`. The keystrokes go out as `tmux send-keys -t "$COORDINATOR_SESSION" "$NOTIFICATION" Enter`, followed by a 0.5-second sleep and one more Enter. This behavior belongs to `hooks/agent-stop-notification.sh` in the multi-agent-swarm plugin for Claude Code.